**Signed in, but the organization's settings don't apply**

Claude Code can report a successful sign-in and a warning together:

```text
Signed in to the organization
The organization's settings won't apply on this computer, because the computer's own managed settings take priority.
```

During a move to the Enterprise Admin Console, this points to an incomplete removal of managed settings, since even a single remaining setting causes the computer to disregard the console. A personal Claude login or API key may fail too. That lasts until everything is removed or the developer runs `claude auth logout`.